For bugs, the escalation brief template in the customer-escalation skill of Anthropic's customer-support plugin includes a Reproduction Steps part. It lists numbered steps for recreating the problem and then records the expected result, the actual result and details of the environment in which it occurs:

```
### Reproduction Steps
[If applicable — follow the format below]
1. [Step]
2. [Step]
3. [Step]
Expected: [X]
Actual: [Y]
Environment: [Details]
```